**Loading a skill's reference files only on demand**

A well-organized Claude Code skill can have Claude open `architecture-guide.md` for a question about system design and never load it for a question about where to add a component. This works when SKILL.md holds just the essentials plus links that state clearly when each supporting file should be loaded, much like a table of contents. Passing 500 lines in SKILL.md is the rule-of-thumb signal to think about moving content out. The technique is called progressive disclosure.